**I'm nervous about connecting Greenhouse to Claude. Won't the plugin change records or message people without asking me?**

According to the Greenhouse plugin's listing in the Claude marketplace, it won't. Its skills show you a preview of each write, such as a note or a stage move, and of each nudge, and then wait for your yes before going ahead. Nudges go out only through your own chat or email tool. For reading data, the listing says the plugin respects your Greenhouse permissions, so what it reads follows the access you already have in Greenhouse.